Legal and business teams are the intended users of a Claude plugin whose marketplace listing says it "helps you move work forward faster with trusted contract data and AI-powered workflows, directly within Claude." The listing belongs to LinkSquares, and it presents the plugin as purpose-built for those two groups. The promise of faster work is a claim made by the LinkSquares listing on the Claude marketplace.